`"ended"`, as a `processing_status` in Claude's Message Batches API, says that the batch is complete. It does not say that every request succeeded. The totals are in `batch.request_counts.succeeded` and `batch.request_counts.errored`, and the outcome of an individual request is in that result's `result.result.type`. In the TypeScript SDK, with `client` as the SDK client and `messageBatch` as the created batch:

```typescript
const batch = await client.messages.batches.retrieve(messageBatch.id);
if (batch.processing_status === "ended") {
  console.log(`Succeeded: ${batch.request_counts.succeeded}`);
  console.log(`Errored: ${batch.request_counts.errored}`);
}
```